Mei is building an internal code assistant on the Agent SDK. She wants Claude to stop wandering into unrelated checkouts on the build machine, yet it still has to read one style guide folder stored elsewhere.

Two Claude Code settings cover this. `permissions.blockReadsOutsideWorkingDirectories` makes the file tools refuse reads outside the working directories, and it does so in every permission mode. It can go in any settings file: user, project, local, or managed.

`permissions.blockReadsExemptPaths` exempts folders or files from that block, which is where the style guide folder belongs. This second key is host-only. It takes effect only through the `--settings` flag, the Agent SDK's `settings` option, or the SDK's `applyFlagSettings()` method. An exemption written into `.claude/settings.json` or `~/.claude/settings.json` would not take effect, so Mei passes it through the SDK's `settings` option in her application.